For years a security awareness trainer has taught staff to spot con artists and report odd requests. Now AI agents work alongside those staff, and an annual course means nothing to software. He wants to know which threats to plan for. Anthropic's "The enterprise guide to securing coding agents," dated November 23, 2026, identifies four agentic risks: leaked credentials and privilege abuse, unvetted dependencies and extensions, data exfiltration, and prompt injection. The last one maps onto his field. The guide presents prompt injection as the agent counterpart of insider risk, which organizations handle today through social engineering awareness training, verification, and reporting paths. With an agent, the guide says, the check moves to the tool call and the network boundary.